**Code review: a Google Cloud request body for Create External Storage**

A teammate submitted this body for the Claude API's beta Create External Storage endpoint (`POST /v1/organizations/external_storage`, sent with `anthropic-beta: efs-2026-10-01`), which registers a bucket in the organization's own cloud account.

```json
{
  "provider_config": {
    "type": "gcp",
    "bucket_name": "gs://acme-google-data",
    "project_number": "acme-prod",
    "region": "us"
  },
  "display_name": ""
}
```

The four keys in `provider_config` are the right ones for Google Cloud Storage, but three of their values and the display name need to change.

**`bucket_name`.** Remove `gs://`, since the field takes the bare name. The name must be 3 to 63 lower-case letters, digits and hyphens, beginning and ending with a letter or digit. A Google Cloud Storage name also can't start with `goog` or contain `google`, so `acme-google-data` still fails after the prefix is gone, and a differently named bucket is needed.

**`project_number`.** The value `acme-prod` is the project ID. This field wants the project number of the Google Cloud project that holds the bucket, sent as a string.

**`region`.** The submitted bucket is multi-region, and neither multi-regions nor dual-regions are supported. The bucket has to be in one of the single regions that the setup guide lists, such as `us-east5`.

**`display_name`.** This optional, human-friendly label must be 1 to 255 characters long, so an empty string is too short. Either supply a name or leave the field out, in which case the returned object has `display_name` null.

The corrected body points to a single-region bucket:

```json
{
  "provider_config": {
    "type": "gcp",
    "bucket_name": "acme-inference-data",
    "project_number": "123456789012",
    "region": "us-east5"
  },
  "display_name": "Production bucket"
}
```